`audiences` and `default_role` each come with a warning in an `auth.issuers` entry, which configures one OpenID Connect issuer on a self-hosted Claude Managed Agents server. `audiences` lists the values that a token's `aud` claim can carry. Adding an application's client ID there makes the server accept that application's tokens from whoever holds one, so add it only if those tokens go nowhere else. `default_role` is the role for callers whose groups match no `roles` entry. Set it only if everyone who can get a token for this audience should have access.